A vault in Claude Managed Agents (the `client.Beta` namespace of the Go SDK) is the object that holds credentials for MCP servers. It supplies the authentication half of an MCP integration. The agent supplies the other half by declaring each server with a name and a URL and no auth. A session joins the two by referencing the agent and attaching the vault.

```go
vault, err := client.Beta.Vaults.New(ctx, anthropic.BetaVaultNewParams{
    DisplayName: "Alice",
})
// later, in anthropic.BetaSessionNewParams:
//     VaultIDs: []string{vault.ID},
```

Tokens and secrets do not belong in the agent definition.